**Q: Which backends can Claude Desktop on 3P talk to, and who sends the invoice?**

Claude Desktop on third-party (3P) mode routes model inference through whichever provider you configure. The choices are:

- Google Cloud's Agent Platform
- Amazon Bedrock
- Microsoft Foundry
- Claude Platform on AWS
- Claude Models on Google Cloud (Anthropic managed)
- a compatible gateway
- the Anthropic API directly

The provider you pick bills the inference usage, and that usage is subject to your agreement with it. Two options split billing from conversation terms: on Claude Platform on AWS the bill comes from AWS, and on Claude Models on Google Cloud (Anthropic managed) it comes from Google Cloud, while Anthropic's Commercial Terms of Service govern the conversations in both cases.